**Q: I keep re-explaining my project to Claude Code at the start of every session. Someone mentioned a plugin called Cognee Memory. What is it?**

Cognee Memory is a plugin in the Claude marketplace that gives Claude Code a memory built on a Cognee knowledge graph, which holds information as connected items. Its listing names three capabilities: session-aware storage, auto-routing recall, and persistent learning across sessions. The last one addresses your problem, since what is learned carries over from one session to the next. The plugin supports two ways of running: local mode and Cognee Cloud. Among its components are cognee-remember for storing data permanently and cognee-search for looking things up in memory.